Two signed files supply the certificates for allowing Claude Desktop on third-party (3P) by certificate on Windows: the app's installer and the agent helper in use on the devices, which runs chats, tasks, and Code sessions. After exporting a certificate from either signature, compare its SHA-1 thumbprint with the values that Anthropic lists, `0D7581D2C51C59DF686C3000C70BF543F9F6C6CB` for the October 2025 certificate and `60C2D9C51F09822FFF4F194DE9EEDB67451292D1` for the October 2026 one. Only after that comparison should it be added as a Microsoft Defender for Endpoint certificate indicator.